An unfamiliar failure shows up in the logs of a public library's book-recommendation kiosk:

```text
`web_fetch` tool use with id `srvtoolu_01HxbWnMRmbWyMfUtJKC45rA` was found without a corresponding `web_fetch_tool_result` block
```

The kiosk never runs web fetches itself, so the developer is puzzled. This 400 `invalid_request_error` from the Claude API points to the follow-up message. Claude had directly called `web_fetch`, a server tool that Anthropic runs, together with the kiosk's catalog function, so the fetch was waiting for the catalog answer. The kiosk sent its `tool_result` block and then a text line naming the branch. A block after the results tells the API that the assistant turn is over, which leaves the fetch unresolved. Removing the text so that the message contains only `tool_result` blocks lets the fetch run; the branch name can go in a separate user message after the turn completes.